**I'd love to digitize our old family recipes, but I'm worried a typed copy will lose all the charm of the originals. Is plain text my only option with Claude?**

Plain text is one of two routes you can take. When you give Claude a handwritten recipe, you can ask for a clean, typed version, or you can request a formatted card that preserves the recipe's vintage character while making it readable.

Since the charm matters to you, ask for the second and say so in your prompt, for example: "Make a formatted recipe card that keeps the vintage character of the original but is easy to read." Someone who only needs the ingredients and steps in legible form can ask for the clean, typed version instead.